**Q: Merge or replace? Updating a Claude Managed Agents agent and unsure which fields do what.**

It depends on the field. In a request to the beta Update Agent endpoint (`POST /v1/agents/{agent_id}`), five parameters are full replacements: `tools`, `mcp_servers`, `skills`, `multiagent` and `execution_identity`. Whatever you send for one of them takes the place of the stored value entirely, with no merging. If an agent has three skills and you send a `skills` array with one entry, the agent ends up with one skill.

The `metadata` parameter works differently because it is applied as a patch: a key set to a string is upserted, and a key set to null is deleted. Any of these fields that you omit from the request is preserved.